**Claude limit resets and billing**

A limit reset restores usage on eligible Claude plans that occasionally receive one, but it doesn't reverse billing. Extra usage that has already been billed is not refunded when the reset is used. The account's usage credit balance also stays the same. This is true of all three types: the five-hour reset, the weekly reset, and the Fable limit reset.